A graduate student in a developmental biology lab has single-cell data from embryonic tissue and wants to know where each cell is heading next, not only what it looks like now. She finds help in Anthropic's knowledge-work-plugins GitHub repository. The bio-research plugin there has an scvi-tools skill, and that skill includes a reference file named `rna_velocity_velovi.md`. The file covers RNA velocity analysis, which estimates the future state of cells, using veloVI. It describes veloVI as a deep learning approach that improves upon traditional velocity methods.

The workflow relies on four Python packages, imported under these names:

```python
import scvi
import scvelo as scv
import scanpy as sc
import numpy as np

print(f"scvi-tools version: {scvi.__version__}")
print(f"scvelo version: {scv.__version__}")
```

The two print lines show her which versions of scvi-tools and scvelo she has installed.